Structured outputs, which make Claude's responses conform to a schema, added Claude Haiku 4.5 as a supported model on December 4, 2025. On January 29, 2026, the feature exited beta on the Claude API for three models: Claude Haiku 4.5, Claude Sonnet 4.5, and Claude Opus 4.5. That release expanded schema support and improved grammar compilation latency. The change did not cover every platform, since structured outputs remained in beta on Amazon Bedrock and Microsoft Foundry on that date.